**Staying consistent with a design system across projects**

Someone working on several design projects in Claude may want all of them to follow one design system, may want to change things right on the canvas, and may want links to more of their everyday tools. Anthropic's product that does all three is Claude Design, which has behaved this way since the beta update announced on June 17, 2026.